**Search tools in the Jobber plugin**

The Jobber plugin for Claude lists seven search tools on its Claude marketplace page. Every name combines the prefix `search_` with a Jobber record type written in the plural, and the types are clients, invoices, jobs, properties, quotes, requests, and visits. The full set, as listed, is:

```
search_clients
search_invoices
search_jobs
search_properties
search_quotes
search_requests
search_visits
```

The plugin shows 20 tools overall, and these seven are among them.